A customer support chatbot built with Claude can serve customers in many languages from a single build. Claude's multilingual support, its ability to read and write languages beyond English, is available on every model, so one bot can cover a varied customer base. If the chatbot lets each customer pick a language at runtime, that choice should be interpolated into the system prompt. The Customer support agent guide for Claude Platform covers building such a chatbot.